**Update Bundle Credential: the success response**

Update Bundle Credential, the beta Claude API endpoint for changing a Claude Tag Bundle's credential, answers a successful request with HTTP 200 and the credential object. That object describes a secret that the Bundle holds for an outside service. The example response contains eleven fields: `id`, `allowed_hosts`, `auth`, `bundle_id`, `created_at`, `display_name`, `last_used_at`, `path_prefixes`, `read_only`, `type` and `updated_at`.